Noor volunteers as publicity lead for a community language school that has no written brand rules. She assumes a review of her flyer will be limited to wording and typos and will pass over risky statements.

That assumption is wrong for the `brand-review` skill in Anthropic's Marketing plugin, from the knowledge-work-plugins repository. The skill marks its legal and compliance flags as "Always Checked" and tells Claude to raise them regardless of whether brand guidelines are configured. There are six: unsubstantiated claims, missing disclaimers, comparative claims, regulatory language, testimonial issues and copyright concerns. Noor's flyer would get the generic review for clarity, consistency and professionalism plus these six checks. A company with a full style guide gets the same six alongside its brand-specific review.